Before writing any code, Andre is sketching a design for connecting his analytics product to Claude. Some customers are analysts in the browser or desktop app, and others are developers at a terminal. He had assumed that one set of numbers would cover everyone.

It doesn't. An MCP server, which appears in Claude as a connector, should keep tool results and tool call durations within Claude's size and timeout limits, and those limits differ between the hosted surfaces and Claude Code.

| Limit | claude.ai and Claude Desktop | Claude Code |
| - | - | - |
| Maximum tool result size | About 150,000 characters | 25,000 tokens, configurable with `MAX_MCP_OUTPUT_TOKENS` |
| Tool call timeout | 240 seconds per tool call | Configurable with `MCP_TOOL_TIMEOUT` |

Since Andre serves both groups, he should check each tool's output size and running time against both columns.